Anthropic's zero data retention (ZDR) agreements concern certain commercial products, among them the Anthropic Messages API and Claude Code on Enterprise plans. They do not reach consumer products. Claude Free, Pro and Max are not among the products to which ZDR applies, and neither is Claude Code when it is used from an account on one of those plans. ZDR is the approved arrangement under which Anthropic does not store inputs or outputs except to comply with law or combat misuse or harm.